While building a debugging panel for a meeting-notes app, an engineer logs everything that arrives during a streamed reply and wants a label for each kind of item. A Claude Messages API stream, as read through `client.messages.stream({...})` in the TypeScript SDK, is described by six event types, found in `event.type`:

- `message_start`: message metadata, once at the beginning.
- `content_block_start`: a new content block, such as text or `tool_use`, begins.
- `content_block_delta`: an incremental update for each token or chunk.
- `content_block_stop`: a block has finished.
- `message_delta`: message-level updates, with `stop_reason` and usage.
- `message_stop`: the message is complete, once at the end.

Three names concern the message as a whole, and three concern individual content blocks, the pieces that make up a reply. The panel can group its labels that way and fill them from a `switch (event.type)` inside `for await (const event of stream)`.